**Does one code execution count as one call?**

*A teammate says that since everything happens inside a single script run, checking 50 endpoints through programmatic tool calling only uses up one tool call's worth of rate limit. True?*

Your teammate is mistaken. Programmatic tool calling on the Claude API has Claude write code that invokes your tools from the code execution container (it needs `code_execution_20260120` or a later tool version), and those invocations get no separate or pooled allowance. They fall under the same rate limits as regular tool calls, and each one is counted individually. A script that checks 50 endpoints with one call apiece therefore contributes 50 tool calls toward the limits. The feature cuts model round trips and tokens, but plan rate-limit capacity around the number of tool calls the code makes.